**Links between cloud accounts and the user profile organization**

A link connects a cloud account or project to the Anthropic organization that holds your user profiles, which attribute Claude requests to end customers. You can't unlink an account or project yourself, so pick the organization carefully before you link anything to it. Zero data retention (ZDR) adds one more step. If you offer ZDR to end customers, plan how to separate traffic with your Anthropic account team before making any link.